**Four departments want their warehouse metrics in a single Agent Skill. How do I stop a pipeline question from dragging in billing and campaign schemas?**

Use domain-specific organization, the pattern meant for a Skill that spans several subject areas: give each domain its own reference file. Anthropic's BigQuery example is arranged this way:

```
bigquery-skill/
  SKILL.md            (overview and navigation)
  reference/
    finance.md        (revenue, billing metrics)
    sales.md          (opportunities, pipeline)
    product.md        (API usage, features)
    marketing.md      (campaigns, attribution)
```

When a user asks about sales metrics such as pipeline, Claude needs only the sales-related schemas in `reference/sales.md`, and it can leave the finance and marketing data unread. That keeps token usage low and the context focused on the question.